**Q: A plugin's setting shows `not_available`. That means I can't add it to a Claude Tag Bundle, correct?**

It depends on why. If the setting shows `not_available` only because nobody chose one, that doesn't block adding the plugin. In the Claude Tag API (beta, Claude Enterprise only), Update Bundle Plugins returns `400` with `plugin_not_available` in these settings-related cases:

- A group of members has its own installation setting for the plugin.
- An administrator set the plugin to `not_available`.
- The plugin has no organization-wide setting, and an administrator set its marketplace's default to `not_available`.

The plugin must also pass the other conditions, which cover its owner, marketplace, approval, content scanning and skills.